**Q: If I give Claude the details of a sale in chat, my understanding is that it creates the invoice in Zoho Books and I look it over there before it goes out. Have I got that right?**

That's correct. The Zoho Books plugin for Claude creates sales and purchase transactions from the details you share in the chat. It covers four types: invoices, quotes, sales orders and purchase orders. The workflow described in the plugin's Claude marketplace listing has two steps. Claude creates the transaction from what you told it, and you then review it in Zoho Books before you send it.